**Should I cut the whole runner machine off from the cloud metadata server?**

*That seems like the simplest way to lock down our self-hosted Claude Code runners behind the Agent Proxy.*

Block less than that. The block applies to the sessions' account or pod, not to the whole machine.

On a VM you may have nothing to add. The runner egress rule, the outbound network rule you apply to runners, already refuses metadata addresses for the runner's user over both IPv4 and IPv6, and other accounts on the VM keep their access. In Kubernetes, use your cloud's control for this.

Expect one consequence: credentials served from the metadata server stop reaching sessions. If sessions need a host's sign-in, save it as a credential in a Claude Tag bundle. The self-hosted Agent Proxy is in public beta.